**The in-memory stores in the Go, PHP and Ruby memory examples**

The in-memory stores in Anthropic's Go, PHP and Ruby examples for the Claude API memory tool are demonstrations. Each one looks at `command` in the `input` of Claude's `tool_use` block and dispatches on it, for a request such as:

```json
{
  "type": "tool_use",
  "id": "toolu_01C4D5E6F7G8H9I0J1K2L3M4",
  "name": "memory",
  "input": {
    "command": "view",
    "path": "/memories"
  }
}
```

They skip path validation, the check that rejects paths outside `/memories`. A production handler adds that check and replaces the store with your own storage.